Anthropic's Batch API accepts large volumes of Claude requests and processes them asynchronously. In exchange, both token categories are billed at half price: input tokens are discounted 50 percent, and output tokens are discounted 50 percent. Claude Sonnet 4.6, for example, drops from $3 input and $15 output per million tokens to $1.50 and $7.50. One feature is excluded. Fast mode, the premium option that raises output tokens per second, is not available with the Batch API.